A data analyst who moved from finance to a chemical manufacturer keeps meeting labels like FIC-101 and LAH-301 in the plant's records. She needs to understand them, and she has to propose labels for some new instruments that the engineers will accept.

The Timebase Historian plugin for Claude includes a skill named tag-naming, which both reads and writes Timebase Historian tag names using the industrial ISA conventions. It draws on ISA-5.1 instrument identification, the convention behind tag names such as FIC-101, TT-205 and LAH-301. It also uses the ISA-95 and ISA-88 equipment hierarchy.

Since tag-naming works in both directions, it fits each half of her problem. Reading applies to the existing names she finds in the Timebase Historian, and writing applies to the new names she must produce under ISA-5.1, ISA-95 and ISA-88.